**Q: I've got a deploy command in Claude Code that takes three values as `$1`, `$2` and `$3`. How should I write the hint so teammates enter them properly?**

Write an `argument-hint`, the frontmatter field that documents expected arguments, and match its order to those positional arguments. The frontmatter reference in Anthropic's plugin-dev plugin shows this pairing:

```yaml
---
description: Deploy to environment
argument-hint: [app-name] [environment] [version]
---

Deploy $1 to $2 using version $3...
```

Here `[app-name]` lines up with `$1`, `[environment]` with `$2` and `[version]` with `$3`. The reference also advises putting each argument in square brackets, choosing descriptive names rather than `arg1` or `arg2`, and keeping the hint concise but clear. Whether an argument is optional or required should be indicated in the description.